Sessions can start failing on a Claude Code self-hosted runner that previously ran fine with `--use-anthropic-git-proxy`, without any change by the operator. If such a session uses only github.com repositories, report the failure to your Anthropic account team, since Anthropic keeps a record of why it declined. Include the session ID, which is found in the log line that reads `the server withheld Anthropic-managed git for this session`. This concerns self-hosted environments, offered in public beta to Team and Enterprise plans.